# Why per-product user counts cannot be added together

The Claude Enterprise Analytics API reports active users for a whole Claude Enterprise organization and also for individual products. Summing the product counts does not reproduce the overall figure.

Any one of three conditions makes a person active for a day:

- Sending at least one chat message in Claude.
- Running a local or remote Claude Code session that is associated with the Claude Enterprise organization and that included tool use or git activity.
- Having a Cowork session with tool use or message activity.

Chat and Cowork unified, which brings Cowork's features into claude.ai chat, adds a source of overlap. Once someone begins using it, their usage shifts from the chat and Cowork figures to the unified figures, while their earlier days remain under chat or Cowork. The shift leaves overall active user counts, total token usage, and total cost for the organization unchanged.

The shift is not complete, however. Voice mode is an example of activity that can still be reported under chat or Cowork, so one person can be in the chat or Cowork count and in the unified count for the same day. On the day a user starts the unified product, or the day it is turned off for them, activity can be divided between products, and the division is not guaranteed to follow any rule.

Longer windows widen the overlap. A weekly or monthly count can list a user on both sides if the window contains both kinds of activity, even on separate days. A month that spans a user's start date is one such window.

Product filters on cost and usage reports have the opposite hazard. A filtered report leaves unified usage out unless `products[]` contains `chat_cowork_unified`.